`low` and `medium` effort are the levels where Claude Sonnet 5.5 is most prone to answer a JSON reasoning task without thinking first. Effort is the Claude API's main control for how much the model thinks. The tasks in question ask for a JSON answer but require a few steps of working out: summing figures in a document, applying a rule, ranking items. Skipped thinking is common on such tasks in general and particularly so at those two levels.